Could Azure simply hand out shorter tokens? The maintainer of a parking-garage support bot on App Service would like that better than loosening anything on Anthropic's side, so she looks for a way to get a fresh managed identity token on demand.

Azure offers none. It issues managed identity tokens with up to 24 hours between `iat` (issued at) and `exp` (expiry), caches each resource's token for that window, and provides no way to force an early refresh. For Workload Identity Federation with the Claude API, the change therefore goes on the federation issuer, Anthropic's record of her Microsoft Entra tenant:

```json
{
  "name": "azure-prod-tenant",
  "issuer_url": "https://login.microsoftonline.com/<TENANT_ID>/v2.0",
  "jwks": { "type": "discovery" },
  "max_jwt_lifetime_seconds": 86400
}
```

Accepting 24-hour tokens has a cost: a leaked Entra token stays exchangeable for longer. If a token leaks, she disables the federation rule. A tight `oid` match in that rule also limits which identities can exchange a token.